**AWS and Google Cloud each offer two routes to Claude, under different data terms**

Naming the cloud is not enough to know which retention rules govern a Claude request, because AWS and Google Cloud each have two routes. What separates the routes is the data processor, the party whose data retention and compliance policies apply. Whether Anthropic's arrangements are available depends on who that is.

Two arrangements matter here. Zero data retention (ZDR) prevents prompts and responses from being stored at rest after the API response is returned, except where needed to comply with law or combat misuse. (ZDR on this page means Legacy ZDR; the newer Enterprise Frontier Safeguards arrangement, EFS ZDR, is in beta.) HIPAA readiness allows data to be retained with safeguards for protected health information.

| Route | Data processor | ZDR | HIPAA readiness |
| --- | --- | --- | --- |
| Claude Platform on AWS | Anthropic | On request, through your Anthropic account representative | Available, with requirements for this platform |
| Amazon Bedrock | The cloud provider | See the provider's policies | See the provider's policies |
| Claude Models on Google Cloud (Anthropic managed) | Anthropic | On request | Available, with requirements for this platform |
| Claude Models on Google Cloud (Google managed) | The cloud provider | See the provider's policies | See the provider's policies |

Both routes that Anthropic processes share the data retention policy of the first-party Claude API. On each of them HIPAA readiness has documented requirements for that platform, which you should read before relying on it.

On Amazon Bedrock and the Google managed offering, Anthropic is not the processor. The equivalent controls are described in those platforms' own data retention and compliance policies.